**Q: Which `stop_reason` means my structured JSON is OK to parse? And what if I get one I don't recognize?**

Parse on `end_turn`. In a Claude API response, `stop_reason` tells you why Claude stopped. With structured outputs (a JSON schema sent in the request's `output_config` parameter), `end_turn` means Claude finished the reply and the JSON can be used.

Three other values have their own handling: `max_tokens` means retry with a higher limit, `refusal` means have a person handle the request, and `schema_enforcement_failed` means retry once or hand it to a person. Any value outside these four means that Claude stopped for another reason, and you should not use the JSON. In Python, parse only inside `if response.stop_reason == "end_turn":` so that unfamiliar values never reach the parser.